Claude Sonnet 5.5, working as a coding agent, often supplements a requested change with tests, documentation, and small supporting files, written to fit the conventions of the repository. No request for them is needed. The habit appears at every effort level and grows stronger as effort rises. It does not distort the main work, since the change that was requested stays close to what was asked. Most teams will welcome these additions.